**Values of `inferenceCredentialKind` for Claude Models on Google Cloud (Anthropic managed)**

`inferenceCredentialKind` is the Claude Desktop on 3P configuration key that says how the app gets Google credentials. It is required for all methods with Claude Models on Google Cloud (Anthropic managed), the Claude API operated by Anthropic and billed through Google Cloud, and takes one of three values:

| Value | Method |
| - | - |
| `interactive` | In-app Google sign-in |
| `vendor-profile` | gcloud sign-in or a credentials file |
| `helper-script` | Helper script |

In-app Google sign-in needs Claude Desktop 19.28495.1 or later.